A developer's weekly knowledge-base builder pulls long session transcripts. When a 503 interrupts one, the job saves its position in a database and plans to resume from that spot the following week.

That saved position will have expired by then. On the Claude Compliance API's messages endpoint for local sessions (those run on users' machines), a transcript is read in a walk of pages linked by a `page` cursor, and these cursors expire 24 hours after the walk's first page. The clock starts at the beginning of the walk, not at the failed request.

The job should store the session ID instead. On the later run, it begins that session again with no `page` parameter:

```text
GET /v1/compliance/apps/sessions/local/{session_id}/messages
```

Keeping the cursor remains correct for short backoff retries within the same run, while it is still valid.